A travel agency's Java backend runs one itinerary agent for hundreds of travel advisors, and every advisor signs in to Slack separately. The developer's first instinct is to put a token into the agent definition, which would mean one agent per advisor.

Claude Managed Agents (the beta API under `client.beta()`) keeps these two things apart. The agent declares the MCP (Model Context Protocol) server with a name and URL and no auth, using `.addMcpServer(...)`. The credentials live in a vault, a store that holds credentials for MCP server URLs. Each session then attaches the right vault with `.addVaultId(...)` on `SessionCreateParams`:

```java
var session = client.beta().sessions().create(SessionCreateParams.builder()
    .agent(agent.id())
    .environmentId(environment.id())
    .addVaultId(vault.id())
    .build());
```

The vault must contain a credential for the URL that the agent declared. The agent is created once during setup and reused, and only the vault differs from advisor to advisor.